While reviewing dependencies for his startup's app, a developer notices that the Anthropic SDK for TypeScript works with a schema library that his project already installs. He asks why the SDK doesn't simply bring along a copy of its own. The library is `zod`, and in `@anthropic-ai/sdk` it is an optional peer dependency.

The CLAUDE.md of the anthropic-sdk-typescript repository gives the reason. Callers pass their own zod schemas to the SDK's helpers. Those schemas are built with the caller's installation, so the SDK has to use the caller's copy of the library. In his app, then, the schemas he hands to the helpers are handled with the `zod` that his own project has installed.